**quick-check.sh**

quick-check.sh is the example command hook script for multi-stage validation in the advanced reference of plugin-dev's hook-development skill for Claude Code. It reads the Bash command from its JSON input and exits 0 immediately when the command matches `^(ls|pwd|echo|date|whoami)$`. For any other command it also exits 0, leaving complex cases to the prompt hook configured alongside it.

```bash
#!/bin/bash
input=$(cat)
command=$(echo "$input" | jq -r '.tool_input.command')

# Immediate approval for safe commands
if [[ "$command" =~ ^(ls|pwd|echo|date|whoami)$ ]]; then
  exit 0
fi

# Let prompt hook handle complex cases
exit 0
```